An illustrator who also writes small web projects with Claude Desktop has scrolled through a collection of moving backgrounds and found none that suits her taste. She would rather design one herself and let her friends use it too, but she does not want to pay for the chance.

BasaltLabs' Backdrop plugin allows exactly that. Besides picking from its open gallery of animated backgrounds for Claude Desktop, a user can make their own background for free and share it. The plugin's Claude marketplace listing says so in one line: "Or make your own for free and share it." A background chosen from the gallery is applied by pasting its command, and it then moves behind the chat in the Code tab.